Tomás exported his settings from the in-app configuration window of Claude Desktop on 3P (third-party) on a Windows machine, changed `coworkSessionRetentionDays` in a text editor, and deployed the file. On up-to-date devices the retention period didn't change. Further down the file sat `taskSessionRetentionDays`, the newer name of the same setting, still holding the old value.

Six keys were renamed in Claude Desktop 19.28495.0, and a macOS or Windows export from the in-app configuration window can contain one setting under both its names. When a single configuration source has both, Claude Desktop takes the value of the newer name, unless that value is blank. Tomás had edited only the earlier name, so his change was ignored. The fix is to search the exported file for both names of a setting and keep the two values the same.